Similar quality for less money was what Jon Noronha anticipated when his company evaluated a new language model against the one it had been using for AI-generated presentations. He reported a better outcome: higher output quality than the previous model, along with significantly better cost-effectiveness for the business. As the Gamma co-founder put it, "I had expected similar quality for lower cost, but Claude 3 Haiku exceeded our expectations."